**`ClaudeAgentOptions(plugins=...)` in the Python Agent SDK**

`ClaudeAgentOptions`, imported from `claude_agent_sdk` along with `query`, has a `plugins` argument that loads Claude Code plugins from local directories. The argument is a list of dictionaries, each with a `"type"` of `"local"` and a `"path"`. The options object is passed to `query()`, and the Python Claude Agent SDK's messages are consumed with `async for`.

```python
import asyncio
from claude_agent_sdk import query, ClaudeAgentOptions


async def main():
    async for message in query(
        prompt="Hello",
        options=ClaudeAgentOptions(
            plugins=[
                {"type": "local", "path": "./my-plugin"},
                {"type": "local", "path": "/absolute/path/to/another-plugin"},
            ]
        ),
    ):
        pass


asyncio.run(main())
```